# Decision Guide: Starting from the claude-quickstarts Browser Demo

A developer looking at the Browser Automation Demo (`browser-use-demo`) in Anthropic's claude-quickstarts repository has two decisions to make: whether it fits the task, and how to build on it.

**Does the task leave the browser?** If it involves other desktop applications, computer use is the match, because it gives general desktop control for any application. The browser demo handles browser-based tasks exclusively.

**Does the task depend on page structure?** The browser demo is optimized for web automation, with DOM-aware features that include element targeting, page reading and form manipulation. Much of what the computer use demo can do is shared, and the browser demo adds web-specific actions and the option of targeting an element by reference instead of just coordinates.

**Is the goal to adjust the demo itself?** New features and changed behavior go into `browser_use_demo/tools/browser.py`, the main tool file. The Docker image is then rebuilt, and a volume mount allows live updates to Python code.

**Is the goal a separate project?** The demo then works as a template. Copy `browser.py` together with the `browser_tool_utils/` folder of JavaScript utilities. Adapt `loop.py`, the sampling loop, for the project's own API integration. For the front end, either build a UI or start from `streamlit.py`, the demo's chat UI.

**Is it headed for production?** The README states that the demo is not for production use and is meant for learning and development only. For production-readiness patterns it points to the Computer Use Best Practices quickstart.